The per-case table on a custom hillclimb results page follows the variant rows. A hillclimb improves a Claude app against an eval over several rounds, and each version tried is a variant. In this table each eval case takes one row, and the scores of all variants sit side by side, with rises and falls marked. The table is either sortable or grouped by `tags[0]`, the first tag on each case, with a mean shown for each group.